**Q: I thought the `CLAUDE_ENV_FILE` script in Claude Code was a static file that I write by hand once. Can anything fill it in while Claude Code is running?**

It isn't limited to hand-written content. Hooks can populate it dynamically too, and four hook events do so: SessionStart, Setup, CwdChanged, and FileChanged.

As background, `CLAUDE_ENV_FILE` holds the path to a shell script. Claude Code runs that script's contents ahead of each Bash command, inside the same shell process, which makes the script's exports visible to the command. So when one of those four hooks adds an export to the file, Bash commands that run afterward can see that variable. PowerShell commands get the file's variables as well in Claude Code v2.1.296 or later, subject to specific conditions.